A test engineer sends a short error-handling snippet to an M5Stack board over serial, one line at a time, and the prompt keeps indenting deeper without ever running it. According to the m5-onboard skill in Anthropic's cwc-makers plugin, multi-line blocks sent to the MicroPython REPL, the board's interactive prompt, need paste mode. Sending `try:` and `except:` line by line makes the REPL accumulate indentation forever. The fix has three steps: press Ctrl-E to enter paste mode, send the whole block, then press Ctrl-D to execute it. The helper `mpy_repl.py` wraps this sequence, so the engineer can rely on it instead of managing the control keys by hand. The skill's `install_apps.py` also uses paste-mode REPL upload when it copies `.py` files onto the device.